Dreams, released for Claude Managed Agents on May 6, 2026, reorganize an agent's memory. Each dream reads an existing memory store alongside transcripts of past sessions, then produces an output memory store. In that output, duplicates are merged, stale entries are replaced, and new insights are surfaced. The feature arrived as a research preview: developers had to request access, and the endpoints were gated by the `dreaming-2026-04-21` beta header.